**Q: I'm new to Anthropic's API for managing organizations. How do I see all our Workspaces, and how do I add a new one?**

Both jobs use the same path in the beta organization API on the Claude platform, and the HTTP method decides which one happens. A `GET` request lists the Workspaces, and a `POST` request creates a Workspace:

```
GET  /v1/organizations/workspaces    # List Workspaces
POST /v1/organizations/workspaces    # Create Workspace
```

Neither call includes a Workspace ID in the path. The calls that act on one existing Workspace, such as getting, updating or archiving it, add a `{workspace_id}` segment after `/v1/organizations/workspaces`.